The output template of the policy-lookup skill in Anthropic's human-resources plugin is a markdown document with a topic heading and five parts:

```markdown
## Policy: [Topic]

### Quick Answer
[1-2 sentence direct answer to their question]

### Details
[Relevant policy details, explained in plain language]

### Exceptions / Special Cases
[Any relevant exceptions or edge cases]

### Who to Contact
[Person or team for questions beyond what's documented]

### Source
[Where this information came from — document name, page, or section]
```

The direct answer comes first, and the citation closes the document.